Twelve lines of nested structs sit in a food-truck ordering backend, all to tell Claude which menu assistant should handle a run. The Go developer copied them from an example and wonders whether something shorter exists, since no particular revision of the assistant is required.

A shorter form does exist in Claude Managed Agents. An agent is the stored, versioned definition of the assistant, and a session is one run that references it. When the version is unimportant, the agent's ID is all the session needs. In `anthropic.BetaSessionNewParams`, passed to `client.Beta.Sessions.New` in the Anthropic Go SDK, the field becomes:

```go
Agent: anthropic.BetaSessionNewParamsAgentUnion{OfString: anthropic.String(agent.ID)},
```

The longer typed variant, `OfBetaManagedAgentsAgent`, is the one to reach for when a session must use a specific agent version. Go SDK 2.16.0 and earlier spell that field `OfBetaManagedAgentsAgents`. The menu assistant has no such requirement, so `OfString` is sufficient.